Predicting a Claude Tag request's outcome from Bundle levels alone can go wrong in three ways in an Anthropic-hosted environment. A request passed by a channel's allow entry usually carries a matching credential from a wider level, although the check stopped earlier. An entry marked `read_only` may rank differently than expected, because its priority can be invisible in the API. Credentials held by the workspace or anything wider are unusable in a channel set to channel-only access. These are the exceptions to Agent Proxy's order of precedence for domain entries (allow and block rules) in the beta, Claude Enterprise-only Claude Tag API.